# Review comments on a Bash helper that deletes a chat

A teammate submitted this helper for the Claude Compliance API (Claude Enterprise organizations only):

```bash
# Removes the chat record
curl -sS -X DELETE \
  "https://api.anthropic.com/v1/compliance/apps/chats/$CHAT_ID" \
  -H "x-api-key: $ANTHROPIC_COMPLIANCE_ACCESS_KEY" \
  -H "anthropic-version: 2026-10-21" > /dev/null
echo "deleted $CHAT_ID"
```

**The request is right.** Method, URL and both headers match Delete chat. The file, project document and project delete endpoints use this same pattern with a different URL.

**The comment understates the effect.** Delete chat permanently removes the chat, its messages and the files attached to those messages. The chat cannot be restored and drops out of list responses. If the chat is in the unified Claude experience, where a chat can continue in a session in the cloud, the sessions started for it are deleted as well. Sessions started by those sessions are left in place.

**The response is thrown away.** A successful delete answers with an `id` and a `type` discriminator, which for this endpoint is `claude_chat_deleted`. Inspect `type` before reporting success.

**The key requirement is unstated.** Reading needs `read:compliance_user_data`, but all four delete endpoints need `delete:compliance_user_data`. The two scopes are granted separately when the Compliance Access Key is created, so a key that retrieves chats does not necessarily allow this call.

Suggested revision:

```bash
# PERMANENT: deletes the chat, its messages and attached files.
# Needs delete:compliance_user_data. Get explicit authorization first.
body=$(curl --fail-with-body -sS -X DELETE \
  "https://api.anthropic.com/v1/compliance/apps/chats/$CHAT_ID" \
  -H "x-api-key: $ANTHROPIC_COMPLIANCE_ACCESS_KEY" \
  -H "anthropic-version: 2026-10-21") || exit 1

if [ "$(echo "$body" | jq -r '.type')" = "claude_chat_deleted" ]; then
  echo "deleted $(echo "$body" | jq -r '.id')"
else
  echo "not confirmed: $body" >&2
  exit 1
fi
```